A redirect is not an acceptable response when Anthropic asks your server for an allow or deny verdict. If the handler moves to a different path, the administrator should configure that new address, since the URL on record must be where the request ends up. Choosing the path is up to you: nothing is added to the end of it, and the HTTPS `POST` goes to the URL in full. These rules govern the Inference hooks endpoint, available to Claude Enterprise organizations only.